`ClaudeModel` constants in Claude for Foundation Models, the beta Swift package for Apple's Foundation Models framework, mirror Claude API model IDs: `.opus5` stands for `claude-opus-5`. Each constant also carries the capabilities of its model. New models arrive as new constants in package releases, and inspecting `ClaudeModel` in Xcode shows the current list.

```swift
ClaudeLanguageModel(name: .opus5, auth: auth) // claude-opus-5; auth holds the credential
```